To fetch a service account's workspace membership from a shell, put the workspace ID and service account ID in the URL and pass an `org:admin` OAuth access token as the bearer value:

```bash
curl https://api.anthropic.com/v1/organizations/workspaces/$WORKSPACE_ID/service_accounts/$SERVICE_ACCOUNT_ID \
    -H 'anthropic-version: 2026-10-21' \
    -H "Authorization: Bearer $ANTHROPIC_API_KEY"
```

An Admin API key placed in the `Authorization` header will not be accepted, whatever the variable is called. The request also sends `anthropic-version: 2026-10-21`. It calls the Claude API's Get Service Account Workspace Member endpoint.